An on-call assistant uses Claude to diagnose server alerts. Its team has two candidate test suites: one reports only a pass rate, and the other also saves each tool call and the runbook note that the agent wrote and later consulted.

The second suite is the better target for an eval hill-climb, the `/claude-api hillclimb` loop of editing a Claude app and re-scoring it. It has an inspectable mechanism: evidence such as a tool-call trace, or an artifact the variant wrote and reused, shows why a variant won. If a new prompt scores higher, the team can open the trace and check whether the agent queried the logs earlier or reused its note.

The pass-rate suite yields only a black-box delta. Such a score difference can't be attributed to a cause, and it may not generalize beyond the tested alerts.